The manual setup for a Claude Code self-hosted environment (public beta, Team and Enterprise plans) is the alternative to the guided command `claude self-hosted-runner setup`. It has you create the environment on claude.ai and start the runner, the process that executes cloud sessions, from a terminal on the host. Choose it when the host can't support an interactive session. Choose it also when an Owner already created the environment and gave you its secret, because the guided setup needs an Owner sign-in.